A URL returned by the publish in the same run is the only basis on which Claude may say that the page of open corrective actions in Claude for Manufacturing has been updated. Without one, the page is offered in the conversation along with the line "The Quality Register was not updated: [reason]." One run of the plugin's Chain 5 workflow yields two pages: Supply Chain, from `supplier-quote-request`, and this one, which also closes Chain 2. It carries the exact title "<Site>: Quality Register" and is updated by the `root-cause-capa` skill.